"Save Claude's request" is the step in which a connector's authorization server records the authorization request that Claude sent during sign-up with Claude (beta). Validation comes first, with the same checks that any authorization request gets. The server then creates a new random value and uses it to store two things in the browser session: the request and the current time. Its pages carry that value along, which keeps the flows in two open tabs from mixing.